A travel-itinerary startup calls Claude on Amazon Bedrock (`bedrock-runtime`) through the Converse API. Long multi-city plans get cut off, and the team wants to continue them instead of regenerating from the first day.

Resumable Messages fits: it is a beta feature that continues a stopped turn with a resumption token, enabled with the beta header `resumption-2026-10-08`. On `bedrock-runtime`, though, it works only through the InvokeModel API. The Converse API doesn't support it.

The team has to move its itinerary calls from Converse to InvokeModel and send the beta header in the way that Amazon Bedrock accepts beta features. Streaming is no obstacle, because InvokeModel works with Resumable Messages with or without it, so both the live planner and the non-streaming email generator can use it. The feature isn't available in AWS GovCloud.